**Q: Is Claude only polishing the wording of replies at Gradient Labs, with the important decisions made somewhere else? That's what I assumed.**

That assumption understates its role. Anthropic's case study says that Claude handles the most critical functions of the Gradient Labs platform, which automates customer support for financial institutions. One of these is understanding a customer's query in the context of the company's knowledge graph so that the response is accurate. The other is executing standard operating procedures (SOPs): Claude determines the next appropriate steps and uses the relevant tools. Dimitri Masin of Gradient Labs cited both Claude's proficiency at the first and its effectiveness at the second.